A crop-advisory service has a client-screening script that one developer runs by hand from a laptop. The team now wants a scheduled job to run it unattended and isn't sure how that job should authenticate.

The script performs Claude Platform's eligibility check, which determines which end customers (the service's own customers) can be offered zero data retention (ZDR) on certain models. The right credential depends on where the check runs. On the developer's own machine, it is CLI sign-in. The scheduled job is a workload, so it uses a Workload Identity Federation token with this scope:

```text
workspace:developer
```

Whichever route the team uses, the credential needs the developer role or higher.